A fleet-maintenance scheduler was prototyped on the Claude API and is now moving to Google Cloud, where the rest of the company's systems live. The prototype makes Claude Fable 5.1 work harder only on turns that reshuffle the week's repairs, without losing the cached conversation. The developer is about to rip that logic out, assuming it won't carry over.

It can stay. On September 3, 2026, the per-message effort beta reached Google Cloud for Claude Fable 5.1, Claude Mythos 5.1, and Claude Opus 5. Per-message effort changes the effort for later turns while preserving the prompt cache.

The beta header is the same one used on the Claude API: `mid-conversation-output-config-2026-07-01`. The scheduler keeps sending it and keeps adding a `role: "system"` message with `output_config.effort` inside `messages` before the demanding turns. The feature is in beta on both platforms.